A PHP tool for a recipe publisher attaches manuscript files to Claude Managed Agents (beta) sessions and displays the agent's messages. Its code both passes and compares `Type` enum cases, which the PHP SDK for Claude API version `2026-10-21` removed for required properties that hold a single possible value.

Strings take their place. For the check on incoming events:

```php
// Before
$event->type === Type::AGENT_MESSAGE->value;

// After
$event->type === 'agent.message';
```

The sending side changes in the same way. `withType()` accepts only the string now, and so does the `type` argument of `$client->beta->sessions->resources->add()`. In `add()` the argument defaults to `'file'`, so the code that attaches manuscripts can either pass `'file'` or leave `type` out of the call.